**Q: Doesn't the spreadsheet audit in Claude's Model Builder plugin always run over the whole workbook? I only want a few cells checked.**

No, it can be narrower than that. The `audit-xls` skill in the Model Builder plugin audits a spreadsheet for formula accuracy, errors and common mistakes, and it has three scopes: a selected range, a single sheet or the entire model. For a few cells, the selected-range scope is the one that fits. The entire-model scope includes financial-model integrity checks, such as "BS balance", meaning whether the balance sheet balances.